Claude Code is the tool in the language migration sample scenario of Anthropic's Code Modernization Playbook. In that scenario, an insurance company, which the playbook does not name, used it to migrate a C-based claims processing system to Java. The team's first step was to have Claude analyze the existing architecture. Claude then created detailed diagrams that revealed hidden dependencies and business logic.